WG consensus, meaning consensus within a Model Context Protocol (MCP) Working Group, appears in three rows of the example authority table in SEP-2149 (created 2025-01-15, Final status). It is enough on its own for technical design within the WG's scope. For additive spec changes, WG consensus comes first and Core Maintainer approval follows. For breaking or fundamental spec changes, WG consensus is followed by Core Maintainer approval plus wider review. These rows illustrate the "Authority & Decision Rights" section that each WG fills in for itself.